**Q: We plan to move live conversations from Claude Mythos 5 to Claude Mythos 5.2, with a rollback path. I figured a version switch in either direction would error on old thinking blocks. True?**

No, thinking compatibility runs one way, and the unreadable direction doesn't fail. Claude Mythos 5.2 reads the `thinking` blocks that Claude Mythos 5 produced, so a conversation moving from `claude-mythos-5` onto `claude-mythos-5-2` retains its earlier reasoning.

Rolling back loses something. Claude Mythos 5 can't read blocks from Claude Mythos 5.2, so the API drops them and the request succeeds without that reasoning. Keep passing thinking blocks back unchanged on every turn. Editing earlier turns is a separate matter, and it does invalidate thinking blocks on Claude Mythos 5.2.